**Q: Can I give my Claude Code plugin marketplace a name that sounds like one of Anthropic's official ones?**

No. `claude plugin marketplace add` refuses any name that impersonates an official Anthropic marketplace, and it reports:

```text
Marketplace name impersonates an official Anthropic/Claude marketplace
```

Choose a name that doesn't look like an official one. If you publish the marketplace, rename it in your `marketplace.json`. The check isn't limited to the moment of adding: Claude Code examines the name every time it reads the marketplace's catalog, so a marketplace registered under an impersonating name before the check blocked it stops loading, along with the plugins installed from it.